The pitch-deck skill in Anthropic's financial-services repository lists typical font sizes for the upper levels of an investment banking slide, with the note that they should be adjusted to the template's specifications. A slide title is 40-48pt bold. A subtitle, such as a market definition or slide descriptor, is 18-22pt bold. Section headers like "Key Projections" are 14-16pt regular, and block labels like "Segments Included" are 12-14pt regular.